Three different needs come up when a Claude Managed Agents session, a stateful interaction with a stored agent, is created. Sometimes the newest configuration is wanted, and the agent's ID as a plain string provides it. Sometimes the session must stay on a known version, which calls for an object of type `agent` carrying `id` and `version`. A one-off change, such as another model for just this run, calls for an object of type `agent_with_overrides`. All three are values of the same `agent` parameter.